Two dispatchers share one inbox through the Claude Agent SDK email agent demo, and their developer, Jonas, has them pressing refresh to see each other's changes. He wants to know what a live version would involve on the connection and in the browser.

The undated UI State and Components Specification, a TypeScript proposal for the demo, lists that work in a checklist that is entirely unchecked. UI state is persistent data, and components are the React views that render it. Over WebSocket, the checklist plans:

- a broadcast of UI state templates on connect
- UI state update messages
- a component templates broadcast
- component instance messages
- component lifecycle handlers and component action handlers

On the frontend, Jonas's task list would hold a custom component loader, a UI state subscription system, a component renderer in chat, interactive component actions and a component panel system.